A plain listing of a Claude Managed Agents memory store comes back with metadata but without the stored text. This is expected in the public beta: `memories.list` uses `view="basic"` unless told otherwise. A review workflow that needs to read every memory's `content` from the listing itself asks for the fuller form, which in the Python SDK is `client.beta.memory_stores.memories.list(store.id, view="full")`.